**Q: Am I right that something called a "vendor agreement" can still end up under the sales-side playbook in the commercial-legal plugin?**

Correct. The vendor-agreement-review skill in anthropics/claude-for-legal is typically used for purchasing-side contracts, where vendors supply your company, but it keeps its side check in place regardless of the document's label. The example it gives is your own template sent to a vendor as part of a reseller arrangement, which counts as sales-side. Claude is therefore told to determine the company's side first, read the matching `### Sales-side playbook` or `### Purchasing-side playbook` from the config, and note in the output which one was applied.